**Q: Never done this before. I have a function that books meetings. What do I write so Claude knows it exists and can judge when it's relevant?**

Describe it in a `tools` list and send that list with your Messages API request. Each entry has a `name`, a `description` and an `input_schema`, a JSON Schema object describing the arguments Claude should pass. A shortened Python version of the calendar tool from Anthropic's tool-using agent tutorial:

```python
tools = [
    {
        "name": "create_calendar_event",
        "description": "Create a calendar event with attendees and optional recurrence.",
        "input_schema": {
            "type": "object",
            "properties": {"title": {"type": "string"}},
            "required": ["title"],
        },
    }
]
```

Pass it as `tools=tools` to `client.messages.create`. Claude then determines whether to call the tool based on the user's request and the tool's description.